A `bash` command issued by a Claude Managed Agents agent on a cloud environment is supposed to run in the sandbox, not on the computer hosting your client. It will run in both places if the client registers the prebuilt agent toolset, `agent_toolset_20260401`, with the helper that executes tool calls locally. Never do that on a cloud environment. Do register all of the custom tools that the client is responsible for answering. The helper is the SDK session tool runner, found in Python, TypeScript and Go.